Anyone who wants to know who is responsible for the GitHub action that lets Claude Code answer questions and make code changes on pull requests and issues will find that the maintainer is Anthropic. SECURITY.md, the project's security policy, says so directly: "This repository is maintained by Anthropic." The repository in question is anthropics/claude-code-action, known as Claude Code Action.